The QuickDesign skill, published in the anthropics/claude-plugins-community repository, makes one hard requirement of every approval message for a banana edit, the Nano Banana image edit that later feeds a Seedance reference-to-video (R2V) run. The message must contain the rendered image's file path and/or public URL, with both forms given when available:

```
Path : /Users/enes/Downloads/funtle-seg1-edit.png
URL  : https://tempfile.aiquickdraw.com/vnp/220afa84...jpeg
```

The URL line is dropped if the image is not yet uploaded, and the path line is dropped if the image exists only remotely. A verbal description alone is never enough to ask for approval.